Whether a developer calls a model such as Claude Opus 5.5 through AWS, Google Cloud, Microsoft Foundry, or one of Anthropic's own products, the generated text carries the same kind of imperceptible mark. The product or surface doesn't decide this, because the mark comes from the model: Claude's text watermarking works at the model level. Exceptions exist for older models. Marking on Claude Opus 3 covers first-party surfaces only, and non-default temperature, top_p, or top_k can make the watermark unreliable on Opus 4.6, 4.5 and 3, Sonnet 4.6 and 4.5, and Haiku 4.5.